Suppose that a machine pretends to be the database server of a crowdfunding site. When the site's agent server connects to it, would it hand over the password? A developer preparing for self-hosted Claude Managed Agents 0.20.0 wants the answer to be no.

An impostor host can collect the password unless the connection string guards against it. Check that every string that uses a password contains one of these:

* `sslmode=verify-full`
* `require_auth=scram-sha-256`, which works only if the database and any connection pooler support SCRAM authentication

If the site's pooler lacks SCRAM support, the second option is out. On Docker Compose, the stack's own connection string needs no change. Strings that the team wrote by hand need one more review before the upgrade, because some forms stop the server from starting.